Keeping `system` and the opening message as last sent is one option when a running Claude conversation already holds an editable, untrusted file there. Each new version is appended as a `tool_use` / `tool_result` pair. Thinking produced since those parts last changed survives, but the old text stays where Claude reads it as an instruction. If they changed earlier in the conversation, also send `prefix_mismatch_behavior: "drop_block"`, which needs `adaptive` thinking. A secret, injected text or personal data that must be deleted rules this option out and has to be removed.